Mei is writing a command-line assistant that acts as a Model Context Protocol (MCP) client. It shows sign-in links when a server asks for them directly, but it prints a failure and gives up when a request comes back with code `-32042`.

That code is `URLElicitationRequiredError`, part of URL mode elicitation, in which a server sends a user to an external page. Under SEP-1036 (created 2025-07-22), returning the error is equivalent to sending an `elicitation/create` request. A server may choose the error to make clear that the elicitation is directly related to the client request that failed.

Mei's client must treat the error as equivalent to `elicitation/create`. It may also retry the failed request automatically after the elicitation completes successfully, for example after receiving a completion notification. The proposal is Final and preserved as a historical record, so she should verify details in the current MCP specification.